**I inherited a Claude Office add-in deployment and don't know which per-user values were set on someone's Entra account. Can I list them all without knowing the key names?**

Query the `/beta/` endpoint of Microsoft Graph and filter the result. The `update-user-attrs` command of the `claude-for-msft-365-install` plugin uses this to dump every extension attribute on a user:

```bash
az rest --method GET --uri "https://graph.microsoft.com/beta/users/<upn>" | jq 'to_entries | map(select(.key | startswith("extension"))) | from_entries'
```

Replace `<upn>` with the person's user principal name. The GET fetches the user from `https://graph.microsoft.com/beta/users/<upn>`, and the `jq` filter keeps only the properties whose names start with "extension". The add-in's attributes on Anthropic's app are named `extension_c2995f3111e74882b7a7ef9def0a0266_<key>`.